Think of `--transform-error` and `--format-error` as the error-side counterparts of two other `ant` CLI flags. `--transform` picks part of a response and `--format` sets the output format; the `-error` versions work the same way on error responses from the Claude API. One fallback matters: should the value given to `--transform-error` match nothing, the CLI prints the entire response body.

```bash
ant beta:agents retrieve --agent-id agent_011CZZVDfwpymJkThABEftc3 \
  --transform-error error.message --raw-output
```